# Design note: staging tool and MCP settings across a mixed-version Claude Desktop fleet

This note orders four managed configuration changes by the Claude Desktop release that introduced each.

**Stage 1, v1.32352.0 (2026-08-17): history export.** `claudeAiImport.exportEnabled` is a boolean that defaults to `false`. Turning it on gives users an export, under Settings > Import & export, of that computer's chats, Cowork tasks and Code sessions, packed as a zip that a different install can import. We set `claudeAiImport.enabled` to `true` in the same change, because export has no effect otherwise.

**Stage 2, v1.32885.1 (2026-08-18): hosted OAuth for MCP servers.** Setting `mode` to `hosted` in `managedMcpServers[].oauth` replaces a self-registered client with a client identity hosted by Anthropic, which vouches for the client at every token request. We must list the exact issuer URLs in `authorizationServer`, since sign-in is pinned to them. This stage depends on the Claude.ai sign-in and cannot begin before the hosted signer is enabled for our organization.

**Stage 3, v1.37937.0 (2026-08-25): MCP timeout.** The integer MDM key `mcpToolTimeoutSec` controls the MCP tool call timeout. Machines configured through JSON use a shorter name:

```json
{
  "mcp": {
    "toolTimeoutSec": "<integer>"
  }
}
```

**Stage 4, entire fleet on v1.37937.0: argument-scoped tool rules.** That release let `builtinToolPolicy` keys be Claude Code permission rules that include arguments, for example `Edit(**/*.env)` or `Bash(curl *)`, alongside bare tool names. `WebSearch` and `WebFetch` were limited to the bare name, and an unusable rule is dropped with a configuration error. This stage waits for the last device to update. An older build discards an argument-scoped `ask` entry as an unknown tool, and the tool then runs unprompted.